**Every command fails partway through a Cowork task**

An event planner had Claude reorganizing hundreds of vendor files in Cowork when the commands began to fail one after another. She told Claude to try again, which had been enough to recover in the past. This time the failures continued.

Cowork's workspace, where Claude's commands run, had stopped unexpectedly. Claude Desktop v18.19841.1 (2026-12-01) changed what happens in that case. Claude's next command no longer starts the workspace again, and commands fail until the workspace starts. Having Claude retry the command therefore doesn't bring it back.

To start the workspace, she sends a message in a new task. Once the workspace has started, the stoppage no longer blocks Claude's commands.